**CMEK scope on Claude Enterprise**

CMEK (customer-managed encryption keys) on Claude Enterprise covers the entire organization, and only one key can be added. The change reaches everyone: adding the key turns off or alters some features for every user. Because of that reach, a first experiment with CMEK belongs in a separate organization. Claude Platform works differently, since a key there is attached to a workspace.